**Q: I broke the JSON somewhere in my `.mcp.json` and can't spot where. Will Claude Code point to it? Also, does `/doctor` really sit silent until it's finished?**

Both were improved in Claude Code 2.1.326, released November 16, 2026. When a settings file or a `.mcp.json` file contains broken JSON, the error gives the line and column, so you can jump to that position in your editor. As for `/doctor`, the silence you remember was the earlier behavior, when it showed nothing until the full report was ready. That release made it share its findings as it works. If you see neither improvement, run `claude --version` and update if you're on something older than 2.1.326.